**Where `${VAR}` may appear in a `managed-mcp.json` server (Claude Desktop)**

The position of a variable decided whether a local MCP server from Claude Code's `managed-mcp.json` ran in Claude Desktop v3.1623.4, released on 2026-10-22. With `${VAR}` confined to `env` values, the server started. With a variable in the command or the arguments, it remained stopped. This distinction applied under two managed configuration keys: `allowedPluginMcpServers`, and `isLocalDevMcpEnabled` when its value was `false`.